**How should I structure code that handles a Claude Messages API response?**

*I'm new to this. Right now I just print whatever text comes back. Is there something I should look at first?*

Check `stop_reason` every time. This field says why Claude stopped generating, and several values need their own handling. In the Python SDK, a `match` statement works well; the `handle_*` functions are yours to write:

```python
def handle_response(response):
    match response.stop_reason:
        case "tool_use":
            return handle_tool_use(response)
        case "max_tokens":
            return handle_truncation(response)
        case "model_context_window_exceeded":
            return handle_context_limit(response)
        case "pause_turn":
            return handle_pause(response)
        case "refusal":
            return handle_refusal(response)
        case _:
            return next(
                (block.text for block in response.content if block.type == "text"),
                "",
            )
```

The default case covers `end_turn` and any other value by returning the first text block, or an empty string if none exists. Add a `schema_enforcement_failed` case if you use structured outputs or strict tools.